Buying signals, activity history, scores, customer relationship management (CRM) data, and enrichment from RoomieAI and Spark are what a user sees after looking up an account or a contact with the Common Room plugin for Claude. The plugin's Claude marketplace listing says the lookup works for any account or contact, and it names the feature Account & Contact Research.